**Q: We're happy with the quality we get from Claude Fable 5. Can moving to Claude Fable 5.1 save us money, or are the improvements only at the top settings?**

The improvements aren't limited to the top. Claude Fable 5.1's capability gains over Claude Fable 5 appear across effort levels (effort being the control that trades intelligence against latency and cost), although they are largest at the higher settings. For your goal, look at `medium`: there, Claude Fable 5.1's results roughly match Claude Fable 5 at lower cost. The default level is `high`, so test the lower ones on your own evals and step down to `medium` or `low` wherever those evals show that quality holds.